Replacing `cma-server` with `cma-onprem` gives the wrong answer for exactly one of the renamed Kubernetes Secrets in self-hosted Claude Managed Agents. On a deployment that started at 0.15.0 or earlier and uses `earlierNames: true` in the server values file, the database password and inference provider Secrets follow the swap, but the one for the server API key and encryption key does not. Where a command says `cma-server-keys`, the correct name there is `cma-onprem-server`.